Lucia, a solo developer, has scattered print statements through her Python MCP (Model Context Protocol) server to see what her tools return. Knowing that a call finished isn't enough for her, since a tool could complete and still hand back the wrong text.

The MCP Inspector answers both questions at once. It is the browser-based testing tool built into the Python MCP SDK, started with `mcp dev mcp_server.py`. After a tool runs, the inspector displays the success status together with the actual data that was returned. If Lucia runs `read_doc_contents` with the document ID "deposition.md" (the button is Execute Tool in version 2 of the inspector), she can confirm that the call succeeded and then read the returned data to verify that it matches what she expected.